**What to read first when building on Zoom Video SDK for Windows v2.x**

A developer starting a Windows video app on Zoom Video SDK v2.x needs an entry point into the documentation. The recommended first read is the SDK Architecture Pattern document, a universal 3-step pattern: get a singleton, implement a delegate for event callbacks, then subscribe and use. That advice comes from the `video-sdk/windows` skill, written against v2.x, which treats the document as the key to the whole SDK. The skill belongs to the partner-built Zoom plugin in Anthropic's knowledge-work-plugins repository on GitHub.